**Exposing an in-network MCP server's operations as custom tools**

Your team keeps an MCP server for build data inside its network and wants a Claude Managed Agents (beta) agent to use it. One route is to wrap the server in custom tools, which are operations you define for Claude to request. This route has a condition: the session must run in a self-hosted sandbox. There, the component that can serve those wrappers and other custom tools from the sandbox is the environment worker.